**Q: Our authorization server URL has a tenant path in it. My reading is that Claude.ai can still discover it, as long as our MCP server implements PRM. True?**

A: True. If a Model Context Protocol (MCP) server implements Protected Resource Metadata (PRM) and returns an `authorization_servers` value with a path, such as `https://auth.example.com/oauth/tenant42`, path-aware discovery works as expected in Claude.ai. Discovery then uses the URL that PRM provides.

The draft deprecation announcement in Anthropic's anthropics/claude-ai-mcp repository labels this setup as recommended. What it removed, effective January 8, 2026, was the fallback for servers without PRM, where Claude.ai appended the MCP server's own path to `/.well-known/oauth-authorization-server`.